**What to do with your own organization's key after the migration**

*Managed Agents, `limited` cloud sandbox. Other orgs' keys are gone. Our own key is still used by sandbox code. Leave it?*

No, plan to remove it too. The main migration of Claude API calls out of a `limited` cloud sandbox in Claude Managed Agents (beta) doesn't touch keys owned by the session's organization, the organization that runs the session. Handle them as a follow-up job in two parts. First, move the remaining Claude API calls that use those keys out of the sandbox. Then remove the keys. Keep in mind that the agent's tool settings, approvals, and budget do not apply to calls that sandbox code makes with an API key or access token from the session's organization.